The x86 VC++ runtime list for a Zoom Meeting SDK Windows app is nearly the same as the x64 list in the Zoom plugin's deployment guide (Anthropic's knowledge-work-plugins repository). It differs in two files. The x86 list leaves out `vcruntime140_1.dll`, which x64 includes, and it adds `API-MS-Win-core-xstate-l2-1-0.dll`, which x64 lacks. The remaining Microsoft Visual C++ runtime DLLs, including `concrt140.dll`, `vcruntime140.dll` and `ucrtbase.dll`, appear in both.